An interior-design app offers two buttons while an agent assembles a furniture sourcing list: "Add a note" and "Start over". Both currently tear down the job and create another.

Claude Managed Agents (beta, header `managed-agents-2026-04-01`) has a separate event for each button when the session has an active outcome, a target result graded against a rubric. For a note such as "no leather", send a `user.message` event, which directs the agent's work as it progresses. For starting over, send `user.interrupt`. It pauses work on the current outcome, marks the `result` (`Result` in C# and Go) of `span.outcome_evaluation_end` as `interrupted` even if evaluation hadn't begun, and allows a new outcome to start.

Neither event is required. If the user presses nothing, the agent keeps iterating by itself until it succeeds or runs out of iterations.